**`FileChanged` hook matcher (Claude Code)**

`FileChanged` is the Claude Code hook event for reacting to specific files instead of every directory change. Its `matcher` lists the filenames to watch, separated by `|`. When Claude Code builds the watch list, it splits the value into literal filenames and does not evaluate it as a regex. This hook watches `.envrc` and `.env` in the working directory and rewrites `CLAUDE_ENV_FILE`, the script preamble run before each Bash command:

```json
{
  "hooks": {
    "FileChanged": [
      {
        "matcher": ".envrc|.env",
        "hooks": [
          {
            "type": "command",
            "command": "direnv export bash > \"$CLAUDE_ENV_FILE\""
          }
        ]
      }
    ]
  }
}
```